When a Claude Managed Agents session has paused because it hit its spend cap, updating the cap gets the work moving again. Post a new `budget`, above the list-priced cost consumed so far, to `/v1/sessions/$SESSION_ID`. Acceptance of that update, in the `managed-agents-2026-04-01` beta, resumes whatever was paused at `budget_reached`. The cURL example requests a $40.00 cap (`"4000"` cents).

```bash
curl -X POST https://api.anthropic.com/v1/sessions/$SESSION_ID \
  -H "Content-Type: application/json" \
  -H "x-api-key: $ANTHROPIC_API_KEY" \
  -H "anthropic-version: 2026-10-21" \
  -H "anthropic-beta: managed-agents-2026-04-01" \
  -d '{ "budget": { "type": "limit", "max_list_cost": { "amount": "4000", "currency": "USD" } } }'
```